**I want my own app to control retries when Claude Opus 5.6 refuses something. What are my options, and what does fallback credit cover?**

What you're describing is client-side fallback, and you can build it two ways. One is the SDK middleware. The other is your own retry: detect `stop_reason: "refusal"` in the Claude Opus 5.6 response, then send the request to another model.

Fallback credit is a beta feature, and it applies to the models permitted as fallbacks for Claude Opus 5.6. Those are `claude-opus-5-5`, `claude-opus-5`, and `claude-opus-4-8`, so choose your retry target from that set. The alternative approach is server-side fallback (beta), which you configure in the request on a supported platform.